**Q: Doesn't Claude Code's Read tool just return a "file unchanged" placeholder when it reads the same file twice? I've been working around that.**

It used to, and you can drop the workaround on current versions. Claude Code 2.1.317, released November 3, 2026, removed the Read tool's stub that said "file unchanged since your last Read". After that removal, reading an unchanged file again returns the file's content. If you still see the placeholder text in place of content, run this to see whether your installed version is older than 2.1.317:

```
claude --version
```